**Task budget: tokens, not seconds, and fixed once started**

A task budget, the token allowance shared by all requests in a Claude agent loop and visible to the model, comes with two caveats for latency work. First, it counts tokens, so its hold on wall-clock seconds is indirect. Second, changing it while a task is under way invalidates the prompt cache. Choosing the amount before the task begins avoids the second problem. When a user is waiting, a limit counted in seconds matches the need better.